The head of internal tools at a large company has requests for AI help from four departments at once. Staff spend their day in chat apps, and he wants evidence that specialist agents can be rolled out there quickly.

Anthropic points to Rakuten, which used Claude Managed Agents to ship enterprise agents across product, sales, marketing and finance. According to Anthropic, these agents plug into Slack and Teams, where employees assign them tasks and get back deliverables like spreadsheets, slides and apps. On the question of speed, Anthropic reports that each specialist agent was deployed within a week. Managed Agents is Anthropic's suite of composable APIs for building and deploying cloud-hosted agents at scale.